A freelance web designer cleared ten gigabytes from a full disk and went looking for a way to dismiss the warning that Claude Code had been showing about unsaved messages. By the time he looked back, it had disappeared, and he assumed everything had been saved.

The first half is normal. Claude Code's `Transcript writes are failing` warning clears on its own at the next successful write to the transcript file, which is the saved record of the conversation. His assumption is the risky half: messages sent while the warning was showing may still be missing when he resumes the session later.

Before v2.1.217, he would have had no notice at all. Claude Code dropped the failing writes without a warning in those versions, and the first sign was a later `--resume` that lacked recent messages.